# Code review: attributing Bedrock and Mantle costs to developers

**Change under review:** a `gateway.yaml` edit meant to make the Claude apps gateway's AWS usage show up per developer.

```yaml
upstreams:
  - provider: mantle
    region: us-east-1
    models: [claude-opus-4-7, claude-haiku-4-5]
    auth: {}
  - provider: bedrock
    region: us-east-1
    auth: {}
    assume_role:
      role_arn: arn:aws:iam::123456789012:role/claude-gateway-bedrock-user
      session_name: email
```

**The `bedrock` upstream is correct.** Its `auth: {}` stands for the gateway's own role, which only calls STS, and it's fine for the assumed role to be in the gateway's own AWS account. `session_name` could also be `sub`. This part needs Claude Code v2.1.281 or later.

**Blocking: the `mantle` upstream has no `assume_role`.** Per-developer attribution calls for `assume_role` with `session_name` on each `bedrock` and `mantle` upstream. As written, the two models routed to Amazon Bedrock's Mantle endpoint are left out. The block takes the same keys on `mantle` as on `bedrock`.

**Check the version before adding it.** On a `mantle` upstream, `assume_role` requires Claude Code v2.1.318 or later, and an older gateway exits at startup with `Unrecognized key(s) in object: 'assume_role'`.

**Move the permissions with it.** Today Mantle's IAM actions belong on the upstream's AWS identity. Once `assume_role` is set, they must be granted to the assumed role. The `auth` block can stay as it is, since it shares its keys with the Bedrock upstream's `auth`.

**Two gaps to mention in the description.** Any upstream that uses `aws_bearer_token` can't take `assume_role`, so adding one later would put its requests under a single principal. Some calls also stay unattributed to individuals: token counting, and the one-token request the gateway sends when it can't count, are recorded under the session `claude-apps-gateway`.